**Q: Is 1280x720 really a reasonable screenshot size for Claude computer use? That's what I've been defaulting to.**

Yes, Anthropic recommends it as a starting point. Its May 13, 2026 guide to computer and browser use calls 1280x720 a safe, practical default for most use cases and gives three reasons. The resolution uses about 80% of the pixel budget, it stays well within both the API's long-edge limit and its total-pixel limit, and it is a standard resolution that models have seen during training. Anthropic adds that it works well for modern web UIs and for legacy desktop applications. The guide covers the Claude 4.6 family (Opus 4.6, Sonnet 4.6, Haiku 4.5) and Opus 4.7, but for Opus 4.7 it suggests starting at 1080p instead.